`between_tools` is a `thinking` type that a `fallbacks` entry can't set for itself in server-side fallback, the Claude API beta that retries refusals on another model. An entry that does so gets this 400 `invalid_request_error`:

```text
fallbacks.{index}.thinking: `thinking.type` "between_tools" cannot be set on a fallback entry; set it on the top-level `thinking` instead
```

Set it on the request, or give the entry another type.